# Troubleshooting: `ant` skips the cloud platform or host you configured

These entries cover the Anthropic CLI (`ant`) when requests seem to ignore a platform or host setting.

## Microsoft Foundry is not selected

**Check what you set.** `ANTHROPIC_FOUNDRY_RESOURCE` by itself does not switch `ant` to Foundry. One of `ANTHROPIC_FOUNDRY_API_KEY`, `ANTHROPIC_FOUNDRY_AUTH_TOKEN` or the `--foundry-resource` flag is required.

**Check the version.** This selection needs `ant` 2.6.0 or later.

## Amazon Bedrock is not selected

Bedrock is chosen by `ANTHROPIC_BEDROCK_REGION` or the `--bedrock-region` flag, on `ant` 2.15.0 or later.

## The settings are right but something else wins

The CLI takes the first credential source that matches, and both platforms sit late in the sequence. Ahead of them come, in order: `ANTHROPIC_API_KEY` or `--api-key-stdin`; `ANTHROPIC_AUTH_TOKEN` or `--auth-token-stdin`; a profile named by `--profile` or `ANTHROPIC_PROFILE`; Workload Identity Federation variables; Claude Models on Google Cloud (Anthropic managed) settings; and Claude Platform on AWS settings. Foundry follows, then Bedrock, and only the active or default profile on disk ranks lower. From `ant` 2.17.0, the `--profile` flag is an exception that overrides the API key and auth token variables.

A leftover key in the shell therefore blocks Bedrock, and so does a Foundry key. Run `ant auth status` to see which credential source and profile won, then clear the earlier source.

## A custom host has no effect

The API host can be overridden with the `ANTHROPIC_BASE_URL` environment variable or the `--base-url` flag. If the variable is set and the command includes `--profile <name>`, `ant` 2.17.0 and later deliberately ignore the variable for that request. When the profile comes from `ANTHROPIC_PROFILE` instead, `ANTHROPIC_BASE_URL` still applies.